**Brief for detection rule authors: alerting on attestation events**

Rules in a security information and event management (SIEM) system often key on severity and outcome. Events mapped from the Compliance API activity `org_security_control_attestation_updated` to OCSF 1.6.0 (the Open Cybersecurity Schema Framework, an open schema for security events) call for other conditions.

**Severity tells you nothing here.** Each Security posture event has `severity_id` `1` (Informational). You choose an alert's priority in the rule that raises it.

**There is no outcome to match.** An attestation is what a person states about a security control; no check produced it. For that reason the activity's `status` is never mapped to `status_id` or turned into pass or fail. You will find it verbatim in `entity.data.status`, for instance `completed`.

**Match on the operation.** `activity_id` reports what happened to the attestation:

- To catch a lapse, match `11` (Deactivate, action `lapsed`).
- To catch a clearing, match `4` (Delete, action `cleared`).
- To catch a new attestation, match `1` (Create, action `attested`).
- To catch a change without also catching renewals, match `3` (Update) and require `unmapped.action` to equal `changed`, since `renewed` is also `3`.

**Mind the actor before using it as a condition.** `actor.user.uid`, `actor.user.email_addr`, `src_endpoint.ip` and `http_request.user_agent` are filled only for a `user_actor`, from `actor.user_id`, `actor.email_address`, `actor.ip_address` and `actor.user_agent` respectively. A `system_actor` supplies `actor.app_name`, taken from `actor.service`. A rule that requires `src_endpoint.ip` therefore never fires on an event with a system actor.